Two kinds of git configuration block Claude Code, on macOS, Linux, and WSL, from bundling a repository for a cloud session started with `claude --cloud`. One is a setting that affects which attribute rules apply and that Claude Code can't follow; the refusal names it along with the fix, and `core.attributesFile` in an included config file is an example. The other is an included config file that sits inside the checkout, solved by moving it out of the working tree or removing the include before retrying. An `include.path` entry that points into the repository causes this second case.